`read:compliance_user_data` is the scope that permits retrieval of chats, files, and projects through the Compliance API for Claude Enterprise organizations. Its companion, `delete:compliance_user_data`, is required in addition when calling the delete endpoints, and only then. The two scopes are granted on a single kind of credential: a Compliance Access Key, which is created in claude.ai and has the form `sk-ant-api01-...`.